Members won't see unified Claude, Claude Code cloud sessions, cloud scheduled tasks, or Remote Control appear automatically when their Claude Enterprise organization switches from the Claude Code and Cowork (local mode) HIPAA configuration to the unified HIPAA configuration. These four newly covered features remain off until an Owner enables them. Existing choices for Skills, code execution, Claude in Chrome, the Code tab, and Cowork (local mode) carry over unchanged. Local work isn't deleted by the switch, but the cleanup already running on members' computers keeps running.